Before applying an import of agents, skills, vault credentials or deployments with the Anthropic Terraform provider, expect gaps in the generated configuration. Because URLs are sensitive, they are left `null`, which affects an agent's `mcp_servers` and a vault credential's `mcp_server_url` and `token_endpoint`. The files of a skill aren't importable, and you add them as `file` blocks. Secrets aren't importable either. For vault credentials and a deployment's GitHub repository, you enter them in the write-only arguments with the `_wo` suffix.